Tomás built a dashboard of daily Claude skill usage, and two things puzzle him. Asking for today's numbers gives an error, and last Monday's figures are slightly different from what he stored on Tuesday. Both are expected behavior of `GET /v1/organizations/analytics/skills`, the beta Get Skill Usage endpoint of the Claude API, available on a Claude Enterprise plan with a `read:analytics` API key.

Data is typically available with a 1-day lag. The lag varies by query, so Tomás shouldn't hard-code it. The error returned for a too-recent date names the latest available day, and his job can request that day instead. Figures may also be revised by a few percent over the following days. To keep the dashboard accurate, he can fetch recent days again and overwrite the values he stored earlier.